**Python desktop extensions in Claude Desktop v7.37095.0**

Python desktop extensions began keeping their packages and their downloaded Python in Claude's data folder with Claude Desktop v7.37095.0 (2026-11-24). Because of that move, the app downloaded these files again after the update. A computer that can't reach a package index or Python downloads can fail to install, reinstall or start such an extension until it reaches them.